A warehouse inventory agent calls tools through the Claude API. Its developer wrote a helper that gathers leftover pieces of Claude's last reply and bundles them with the next outgoing message from the user side. The request fails with a 400 `invalid_request_error`:

```text
messages.{i}.content: thinking blocks may only be in `assistant` messages
```

Among the pieces that the helper copied was a thinking block, the content block that holds Claude's reasoning. It ended up inside a `user` message, where the API doesn't allow it. Only `assistant` messages can contain this kind of block.

The repair is to move the block back into the assistant message that it originally came from. The developer rewrites the helper so that Claude's reply stays whole as an assistant turn and the `user` message holds no thinking blocks.